Dev merged a fix and watched it go in. Now his search of the codebase says the line isn't in the file, and he is starting to suspect a broken merge.

The deploy-rollout triage reference in Anthropic's On-Call Kit, an example playbook with fictional incidents, points him elsewhere. When evidence says something impossible, such as "the merged fix isn't in the file", and it was read through a cache, a contents API or a search tool, suspect the measuring instrument before the system. Caches serve stale reads, and some search tools silently skip files that they mis-detect as binary.

Dev should pin his read to a commit SHA, so that he sees the file at one exact revision. He should also re-run the search with detection quirks ruled out before concluding anything about the merge.